**How do I line up a Claude auto-connect token exchange with the logs in our identity provider or the authorization server?**

Use `assertion_jti` from the `mcp_server_managed_auth_token_exchanged` activity in the Compliance API feed (`GET /v1/compliance/activities`). This activity covers a user's attempt to get an access token for an MCP server via enterprise managed authorization (auto-connect). The `assertion_jti` value is the JWT ID of the identity assertion presented to the authorization server, meant for cross-reference with the identity provider's or authorization server's logs. It is optional and applies when an assertion was issued. A second optional field, `authorization_server_issuer`, holds the issuer identifier of the authorization server the exchange was attempted against, which tells you whose logs to search.